Random assignment is what balances the arms of a randomized trial, and on that reasoning a hypothesis test of baseline differences is out of place. A baseline table built on this view reports means, medians, counts and percentages for each arm and carries no p-values. That is the rule, and the stated justification, in the Step 4 operations reference of Anthropic's clinical-trial-protocol skill, a Claude Code skill in anthropics/healthcare that drafts preliminary device and drug trial protocols.